**Cloud provider user with an account team: which rule wins?**

An organization that accesses Claude through a cloud provider, has an Anthropic account team and doesn't run a platform for its own customers follows the cloud provider rule, because it comes earlier. Platforms rank first, cloud provider users second, organizations with an account team third and those without one last. This first-match order decides use of Claude Opus 5.6 under legacy zero data retention (Legacy ZDR). Enterprise Frontier Safeguards requests and App Attest apps are excluded from it, and Cyber Verification Program requests might not be covered by the eligibility it yields.